**Q:** We have a `delete_branch` tool in a Go service that uses Claude, and a teammate wants a person to sign off on every deletion. We use the tool runner. How should we wire this in, and is there anything that could bite us?

**A:** Make the sign-off the first step of the `delete_branch` handler, ahead of the code that deletes anything. With the Go SDK's beta tool runner (`BetaToolRunner` in the `toolrunner` package), the handler is where a call can be refused, because the runner always executes requested tools. If sign-off is refused, return an error and the deletion never happens.

The thing to watch is concurrency. Handlers for a single turn run at the same time, so two deletion requests in one turn can reach your approval function together. Write that function so it is safe to call in parallel.